**Claude for Word: filling templates**

Claude for Word, a Microsoft Word add-in generally available on Pro, Max, Team, and Enterprise plans, fills templates by drafting sections in the document's heading and paragraph styles. It uses the template's formatting as it generates content, so new headings, bullets, and table entries match what is already there. Tables populate in place, without reflowing the layout or changing column widths. One example prompt is "Draft the Key Risks section with four risks in the template's style."